**Q: Maintenance repaired the machine shortly before our rejects started. A repair fixes things, so surely we can cross it off the suspect list?**

The root-cause-capa skill in Anthropic's Claude for Manufacturing plugin keeps it on the list. Its maintenance-correlation check asks whether the machine was serviced, adjusted or repaired shortly before the failures began. The reasoning is that a repair is a change, and a change is a candidate cause, including because the repair may have been done wrong. There is a condition on running the check: it depends on aligned timestamps, so it is gated on `time-alignment.md` verifying. Where alignment fails, the check does not run, and the output says so.